**Fast mode for Claude Fable 5.2: announcement date**

Fast mode is a faster way of running a Claude model, and Anthropic announced on November 9, 2026 that it was available for Claude Fable 5.2. The changelog entry on claude.com was titled "Fast mode is now available for Claude Fable 5.2". It described output up to 2.5 times faster, priced at $16 per million input tokens and $80 per million output tokens.